A product manager at a logistics firm needs a rough layout of a new screen and a few slides for Friday's review. Her company runs Claude Desktop through its own cloud provider, and she wonders whether that setup lets her ask for either one.

It does, in beta. On November 19, 2026, Anthropic's Claude changelog announced Design and Slides in beta on Claude Desktop with a third-party provider. Organizations that run Claude Desktop through such a provider can ask Claude for a design or a slide deck and then edit it.

The condition she has to check is the app version: it must be Claude Desktop version 4.16336.0 or later. The features are also off by default, so an admin has to turn them on for her organization first.